If your OAuth app uses `example.com` along with subdomains such as `login.example.com`, one proof of control over `example.com` is enough for all of them, and you don't have to repeat it later. Sign in with Claude (beta) treats a domain that reads **Proven** in the Claude Console as covering its subdomains too, and the domain keeps that status.